**Does a `.proxied` relay need to translate some Apple-specific format into Claude's format? I assumed I'd be writing a converter.**

No converter is needed. When a Swift app uses `.proxied` authentication in Claude for Foundation Models (beta, for Apple's Foundation Models framework on OS 27), the requests that reach your relay are already standard Messages API requests. Your server has two jobs. First, it attaches a credential as `Authorization: Bearer <credential>`, where the credential is either a Workload Identity Federation access token or a Developer API key held on the server. Second, it forwards the request to `https://api.anthropic.com`. Because the credential is added on your side, the app itself contains no Claude API key.